Company procedures become something Claude can answer from once they are placed in the prompt as structured XML and paired with a rule about using them. Give every article an identifier, a title and its body text, then instruct Claude that the knowledge base is always to be checked first when it helps a user. A password article would look like this:

```text
<kb>
  <entry>
    <id>1</id>
    <title>Reset Active Directory password</title>
    <content>1. Go to password.ourcompany.com
2. Enter your username
3. Click "Forgot Password"
4. Follow email instructions</content>
  </entry>
</kb>
```

The wrapper that groups such articles is the `<kb>` block.